# The `sources.reply_mode` schemas of the Claude Tag Slack workspace resource

The Anthropic Terraform provider, which is in public beta, manages an Anthropic organization and its Claude Managed Agents resources as code. One of its resources, `anthropic_beta_claude_tag_slack_workspace`, represents a Slack workspace that the organization has connected, either itself or through its Slack Enterprise Grid.

A nested schema describes the attributes that sit inside another attribute. Under `sources.reply_mode`, this resource defines six of them: `default`, `slack_channel`, `slack_default`, `slack_grid_channel`, `slack_parent_channel` and `slack_workspace`. They fall into two groups. The `default` and `slack_default` schemas list no attributes at all. The remaining four do list attributes, and every attribute they list is read-only.

Three of those four hold a single String identifier. In `sources.reply_mode.slack_channel`, the attribute `slack_channel_id` is the channel's identifier. The schema `sources.reply_mode.slack_parent_channel` uses the same attribute name, `slack_channel_id`, but there it identifies the parent channel. Both values start with `slch_`, so the prefix alone does not distinguish a channel from a parent channel. The path to the attribute is what separates them.

The third single-identifier schema refers to a workspace. Inside `sources.reply_mode.slack_workspace`, the read-only String `slack_workspace_id` gives the workspace's identifier, and its value begins with `slws_`.

The fourth schema with content, `slack_grid_channel`, is built differently. Its one listed attribute, `slack`, is not a String but has a nested schema of its own.